**Why local Code sessions can be off despite one setting allowing them**

Local Code sessions, the ones that run on the device, can be unavailable in Claude Desktop even though Claude Desktop's configuration does not set the switch to `true`. The same key can also be set in Claude Code's managed settings, and where both places set it, either one holding `true` turns the sessions off. An administrator investigating this should look in both locations for `disableDesktopLocalSessions`.